**Claude Haiku 4.5: does earlier thinking persist across turns by default?**

No. On the Claude API, when a request doesn't include the `clear_thinking_20251015` strategy, Claude Haiku 4.5 keeps thinking only for the turn in progress. The same default applies to:

- Claude Opus 4.1 and earlier
- Claude Sonnet 4.5 and earlier
- Claude Haiku 4.5 and earlier

A shared version number doesn't imply a shared default. Claude Sonnet 4.5 and Claude Haiku 4.5 keep only the in-progress turn's thinking, while Claude Opus 4.5 keeps all prior thinking. The `clear_thinking_20251015` strategy manages `thinking` blocks from earlier assistant turns and is the way to override a per-model default. It belongs to context editing, a beta feature enabled with the header `context-management-2025-06-27`.